**Q: A teammate told me the Brandfetch plugin for Claude just grabs company logos, so it wouldn't help with the wording of an email. Is that right?**

No, your teammate's description is too narrow. According to its Claude marketplace listing, the Brandfetch plugin pulls a brand's full identity into your conversation, and the listing names four parts of that identity: logos, colors, fonts, and voice. Voice is the part that concerns wording. The stated aim is that Claude can generate decks, emails, and assets "grounded in how a company actually looks and talks," so emails are among the outputs the listing names explicitly, alongside decks and other assets.